**`agent_managed: true` in the entity-compliance skill**

`agent_managed: true` is the tracker flag that the entity-compliance skill, in Anthropic's claude-for-legal corporate-legal plugin, sets on international entities with a local agent. The skill has Claude ask whether a local filing agent or registered office agent handles compliance, and whether group-level reports are required, such as country-by-country reporting, beneficial ownership registers or economic substance filings. Report mode lists flagged entities separately, with a note to confirm status with the local agent rather than a calculated due date.

```yaml
        agent_managed: false   # set true for international entities where a local agent handles compliance
```